Descript is a plugin in the Claude marketplace, listed at claude.com/marketplace/plugins/descript with an "Add to Claude" button. Its tagline reads "Transcribe, edit, clean up, and clip videos and podcasts," which names the four kinds of work it covers. The listing describes Descript as a video and podcast editor that the user directs from Claude.